Interactive message cards that a Zoom bot posts or updates come at the end of a short chain of events. Before the cards appear, the bot has looked up channel and member lists by calling Team Chat endpoints, and that lookup began when a slash command arrived at the chatbot webhook. This sequence is the flow of the Team Chat standup bot scenario in the rivet-sdk skill, which belongs to the Zoom plugin for Claude in the anthropics/knowledge-work-plugins repository.